**Scenario: a redirecting address and a live dispatcher**

An operator runs self-hosted Claude Managed Agents 0.16.0 on Kubernetes with two environments, each in its own namespace, `cma` and `cma-staging`. While preparing an upgrade, she notices that the `ANTHROPIC_BASE_URL` of the dispatcher, the component that manages sandboxes, points to an address that replies with a redirect. The new release's dispatcher doesn't follow redirects, so for an upgrade from 0.16.0 or earlier the setting has to name the server's final address.

Her first idea is to edit the value immediately. She drops it, because a dispatcher whose proxy or `ANTHROPIC_BASE_URL` changes while it is running can delete sessions' files.

She follows "Stop running work" through step 3 instead. That halts the dispatcher and its sandboxes, and she leaves the servers running. Next she reads a session through the final address. The request returns `200`, which is the result she needs before continuing.

She then writes the dispatcher setting into two sandbox values files, the old release's and the new release's, and applies it with the running release's chart. A `.spec.replicas` conflict appears, so she resolves it. After the settings have applied, she starts the dispatcher in each environment, varying only the namespace:

```bash
kubectl -n cma scale deployment cma-dispatcher --replicas=1
kubectl -n cma-staging scale deployment cma-dispatcher --replicas=1
```

Her own workers and her clients start last. The same sequence would apply if she had been changing the dispatcher's proxy rather than its address.